When cache reads fall in a Claude API app, the right response is to track down exactly what invalidated the cache. Noticing the fall requires familiarity with how the usage fields look while caching is working normally, and it requires checking again whenever anything changes instead of only once at the start. These three habits are the load-bearing practices of prompt caching on the Claude API.